After a failed first project, a graduate student decides that his next one should have no chance of going wrong. The Risk Assessment and Assumption Analysis skill in Anthropic's Bio-Research plugin takes a different view. Its core principle is "Don't avoid risk; befriend it." The skill explains that eliminating risk is the wrong goal, because risk-free projects tend to be incremental. What it asks instead has three parts: name the risk, quantify it, and work steadily to chip away at it. For the student, naming means listing every assumption the project makes. Quantifying means giving each assumption a risk level from 1 to 5 and an estimate of the months needed to test it. Chipping away includes developing mitigation strategies for the assumptions scored 4 or 5.